**The `unstable_v2_*` session APIs in the Claude Agent SDK for TypeScript**

`unstable_v2_createSession`, `unstable_v2_resumeSession` and `unstable_v2_prompt` were the experimental v2 session APIs added in version 0.1.54 of the Claude Agent SDK for TypeScript. Their purpose was simpler multi-turn conversations. One method of the V2 session API later changed name: version 0.1.72 turned `receive()` into `stream()` for consistency with Anthropic SDK patterns.